**Q: I'm new to this. What sort of thing would I actually type to Claude once Clear Street Studio is connected?**

Ordinary questions about your Clear Street portfolio and activity are what the connector is for. The Clear Street Studio listing in the Claude marketplace offers four example prompts:

- "What are my largest positions across all accounts today?"
- "Show me yesterday's filled orders in account ABC123."
- "Summarize P&L for my entity this month."
- "Is TSLA on the easy-to-borrow list, and what locates do I have open?"

The examples cover positions, filled orders, profit and loss for a legal entity, and securities lending. Substitute your own account identifier or stock symbol for ABC123 and TSLA.